**Q: One file inside my multi-file skill is outdated. How do I swap or remove only that file? Claude Desktop for Claude for Government, Windows.**

Work on the file in the skill's folder:

1. Go to **Plugins > Skills** (**Customize > Skills** on earlier versions) and open the skill.
2. In the skill's three-dot menu, select the item that starts with **Show in**.
3. Open the highlighted folder, and change or delete the file.
4. Return to Claude Desktop and select **View > Reload**, or press F5 on Windows.
5. Start a new chat.

This route touches a single file. By contrast, uploading a `.skill` or `.zip` file with several files replaces the whole skill and deletes any file that it omits.